**Where the retry discount does and doesn't reach**

A concert promoter's engineering team wrote a shared helper that retries refused Claude requests on another model without paying to cache everything twice. They want it in three places: a fan chat on plain Messages API calls, a tour-logistics agent on Managed Agents, and a press-kit writer using Resumable Messages.

Only the fan chat can use the helper as written. It relies on fallback credit (beta `fallback-credit-2026-07-01`), which exists only on the Messages API. Managed Agents doesn't offer it, so the logistics agent has to handle its refused turns separately.

The press-kit writer still gets the saving by a different route. With Resumable Messages, retry on another model using the resumption token, which gives the same credit. A request with `resumption` turned on can't send `fallback_credit_token`, and its refusals return `null` in that field.